The Claude Console's **Create workspace** flow, started from the Workspaces page, links a new Claude Platform workspace to a customer who holds their own bucket. An Organization Admin makes these selections:

- **Use this workspace exclusively for one of your customers**
- **Enterprise Frontier Safeguards**
- The customer's bucket, for both storage settings
- The customer's key, when one exists

Two of these choices can't be undone. The customer on the workspace can't be swapped or removed afterward, and a key stays attached permanently.